# Decision guide: choosing the `anthropic-beta` value for raw HTTP calls to Managed Agents

Claude Managed Agents is a beta product. The Anthropic SDKs fill in its required beta headers for you, but a client that builds HTTP requests by hand has to choose the `anthropic-beta` value for each request. These questions settle the choice.

**Is the request for a core Managed Agents feature?** Agents, Environments, Sessions, Events, Session Resources, Session Threads, Outcomes, Multiagent, Vaults, Credentials and Deployments are all enabled by one value:

```
anthropic-beta: managed-agents-2026-04-01
```

**Does it go to a memory store endpoint?** Send `agent-memory-2026-07-22` and leave `managed-agents-2026-04-01` off. A memory store request that carries the two together gets a 400 response, so a client cannot send both values on every request as a shortcut.

**Does it attach a memory store to a session?** Treat it as the session call that it is and use `managed-agents-2026-04-01`. The presence of a memory store in the request does not move it to the memory header.

**Is it a file listing filtered by `scope_id`?** That filter narrows the list to the files of one Managed Agents session, and it requires `anthropic-beta: managed-agents-2026-04-01`.

**Is it any other Files API call, or a Skills API call?** Send no beta header. Both APIs are out of beta.

Ask the `scope_id` question before the general Files question, since session-scoped listing is the case where a Files request still needs the Managed Agents value.